**Before I add another plugin to my setup, I like to know how widely it's been picked up. How many installs does Pyright LSP have in the Claude marketplace?**

The Claude marketplace listing for the Pyright LSP plugin showed 109,778 installs. That figure belongs to the plugin that integrates Pyright, Microsoft's static type checker for Python, into Claude Code as a language server for type checking and code intelligence. If you install it, the language server activates automatically when you open Python files, and it supports both `.py` files and `.pyi` stub files.